**Verdict key of the run1-toml difference report**

The run1-toml difference report, kept in Anthropic's `code-migration-kit-with-claude-code` repository, judged every difference between two TypeScript translations of toml 0.10.2's `encoder.py`. Translation A followed the rulebook and Translation B was a scratch baseline. Four verdicts were available: "rulebook right" meant A's rulebook-derived answer wins, "native right" meant B's independent answer wins, and the remaining two were "both defensible" and "both wrong". Gaps that the comparison exposed in the rulebook became numbered amendments, such as Amendment 1 and Amendment 2.